**Q: What usually makes a second answer accidentally correct on a math multiple-choice question, according to Anthropic's check-for-understanding skill?**

The k12-check-for-understanding skill, in the anthropics/k12-teacher-skills repository, names four recurring sources of a second defensible answer and says they are worth checking directly:

- **Factor order**, since `a × b` and `b × a` are the same number.
- **Equivalent forms**, such as `1/2` and `0.5` both appearing among the options.
- **A right verdict reached by invalid reasoning**, when the choices are whole statements.
- **Rounding, units or unstated precision**, when the question doesn't fix how precise the answer must be.

The list belongs to Gate A, the verification step in which Claude confirms that each multiple-choice item has exactly one defensible answer.